An internal developer portal at a logistics firm needs a panel showing which code repositories each running agent has mounted. The portal is written in Go, a reporting job uses Java, and the on-call staff prefer the terminal.

Claude Managed Agents (beta) exposes this as listing a session's resources, where a mounted GitHub repository counts as a resource. The HTTP endpoint is `GET /v1/sessions/{session_id}/resources`, and each SDK spells the call in its own style:

| Language or tool | Call |
| --- | --- |
| Python, TypeScript, Ruby | `client.beta.sessions.resources.list()` |
| Go, C# | `client.Beta.Sessions.Resources.List()` |
| Java, Rust | `client.beta().sessions().resources().list()` |
| PHP | `$client->beta->sessions->resources->list()` |
| CLI | `ant beta:sessions:resources list` |

The portal uses the Go form, the reporting job the Java form, and the on-call staff the `ant` command. Each listed resource includes its `id` (`ID` in Go and C#), which is the value needed for updates such as rotating a repository's token.